**Which statuses can a Claude API key have?**

I'm writing a switch statement over the key's state. I had only "active" and "disabled" in mind. Am I missing any?

You're missing some, and `"disabled"` isn't one of the values. In the Claude API's beta organization endpoints, a key is described by a `BetaAPIKey` object, and its `status` field takes one of four values: `"active"`, `"archived"`, `"expired"` or `"inactive"`. A key that was turned off with the Disable API Key endpoint (`POST /v1/organizations/api_keys/{api_key_id}/disable`) has the status `"inactive"`. Use `"inactive"` for your disabled branch, and add cases for `"archived"` and `"expired"`.